RocketReach's connector for Claude can build prospect and lead lists using two groups of criteria. The person-level criteria are title, seniority, department, location, skills and years of experience. The company-level criteria are size, revenue and industry. Its Claude marketplace listing presents this list building as one of the connector's uses, alongside contact lookup and company search.